Instead of a test report, a run of Anthropic's Python async tool loop program (background tools on the Claude Messages API) may end with a line saying that Claude stopped early. This check prints it for any stop reason other than `tool_use` or `end_turn`:

```python
if response.stop_reason not in ("tool_use", "end_turn"):
    print(f"Claude stopped early: {response.stop_reason}")
    return
```

If the line reads `Claude stopped early: max_tokens`, increase the number in the loop's `client.messages.create` request and start the program over. The parameter to change is `max_tokens`.